Staff at a sailing-school scheduling product move between teams often, and the security lead suspects that former team members can still edit security sign-offs in the Claude organization. He wants to hear about any edit by someone other than the four current owners.

A sample Security posture rule on Claude Platform does this with stored Compliance API Activity Feed activities. He keeps the owners' `user_id` values in his security information and event management (SIEM) system as `allowed_user_ids`, then adapts this language-neutral query:

```sql
type == "org_security_control_attestation_updated"
AND actor.type != "system_actor"
AND NOT (actor.type == "user_actor" AND actor.user_id IN allowed_user_ids)
```

It catches an attestation (the sign-off on a control) being recorded, changed, saved again or cleared. Two kinds of actor pass quietly: a `system_actor` and a `user_actor` on the list. Any other actor fires the rule.